**Patch and snapshot: two records per round**

`vN/change.patch` and the artifact snapshot are the two records that round N of eval hill-climbing leaves about its change to a Claude-powered app. The patch is the diff, saved so that the change can be reverted cleanly. The snapshot is the full post-change artifact, such as the system prompt or a skill file stored as `vN/skill.md`. It lets the round be inspected by itself, with no need to replay the patches from earlier rounds.